Nothing was created, yet no error appeared. A coding agent working on a wedding-planning app ran the sync for a new Claude Managed Agents file, got a list of proposed changes, and was returned to its shell.

That is how `ant apply` (Anthropic's `ant` CLI, 2.18.0 or later) behaves without a terminal: it prints the plan and exits. It applies only with `--yes`, which stands for approval of the plan. That approval belongs to the user, so the coding agent shows the dry run and adds the flag only after a go-ahead:

```sh
ant apply --dry-run -v agents/planner.md
ant apply --yes agents/planner.md   # after the user approves
```

The plan also covers whatever `claude-lock.json`, the record of resource IDs, already tracks. It can therefore create or change resources beyond `agents/planner.md`. If it touches anything the coding agent did not write, the agent should stop and ask.